Priya handles HR and payroll at a housing nonprofit. Her director has mentioned bringing in a funded fellow for a year through an Anthropic program, and Priya needs to know who would formally employ this person and who pays for the arrangement.

The program is Claude Corps, a fully funded 12-month fellowship that places AI-trained, early-career fellows inside mission-driven organizations. Anthropic funds and manages Claude Corps in partnership with CodePath. CodePath serves as the employer of record for the fellows, meaning that it is the organization that officially employs them. The roles therefore divide clearly in Priya's notes: funding and management come from Anthropic, working with CodePath; the employer of record is CodePath; and her nonprofit would be the host organization where the fellow works full-time and in person.